**Just moved from a Console org to Claude Enterprise. Does my `sk-ant-admin` key still work for `/v1/organizations/analytics/usage`?**

Use a different credential for the Enterprise organization. The Usage and Cost Analytics API (beta) serves both kinds of organization, but each authenticates its own way:

- A Claude Console organization uses an Admin API key (`sk-ant-admin...`) or an `org:admin` OAuth token.
- A Claude Enterprise organization uses a key with the `read:analytics` scope.

In Claude Enterprise, scoped keys are created in claude.ai by the primary owner, so ask that person for one carrying `read:analytics`. The same rule covers `/v1/organizations/analytics/cost`.